**`$ARGUMENTS[0]` and the `$0`, `$1` shorthand**

`$ARGUMENTS[0]` is the bracket syntax for indexed arguments that Claude Code adopted in version 2.1.19, replacing the earlier dotted form `$ARGUMENTS.0`. Alongside this change, 2.1.19 added a shorthand: `$0`, `$1` and so on give access to individual arguments inside custom commands.

```text
$ARGUMENTS.0     old indexed syntax
$ARGUMENTS[0]    bracket syntax, from 2.1.19
$0, $1           shorthand, added in 2.1.19
```